**Q: I've been treating Claude Cowork as something only for repeating jobs. Is that what Austin Lau's checklist says? And what counts as inputs and outputs?**

A: Not quite. Lau, growth marketing lead at Anthropic, says one-off tasks are fine. He calls recurring tasks the sweet spot because you can schedule them in Claude Cowork to run before you're at your desk. On inputs, he looks for more than one thing going in: multiple files, a whole folder, or a file plus some connectors, which link Claude to apps you use. With only one input, chat probably handles it fine for the most part, though he advises experimenting anyway. The output should be a deliverable you can attach, present, share or repurpose, such as a doc, deck, spreadsheet or CSV.